`$client->beta->vaults->credentials->create` adds a credential to an existing vault (a store of MCP server credentials) in the PHP SDK for Claude Managed Agents (beta). It takes `vaultID`, `displayName` and an `auth` array. For OAuth, `auth` has the type `mcp_oauth`, plus `mcp_server_url`, `access_token`, an `expires_at` timestamp and a `refresh` block.

```php
$credential = $client->beta->vaults->credentials->create(
    vaultID: $vault->id,
    displayName: "Alice's Slack",
    auth: [
        'type' => 'mcp_oauth',
        'mcp_server_url' => 'https://mcp.slack.com/mcp',
        'access_token' => 'xoxp-...',
        'expires_at' => '2026-04-15T00:00:00Z',
        'refresh' => [
            'token_endpoint' => 'https://slack.com/api/oauth.v2.access',
            'client_id' => '1234567890.0987654321',
            'scope' => 'channels:read chat:write',
            'refresh_token' => 'xoxe-1-...',
            'token_endpoint_auth' => [
                'type' => 'client_secret_post',
                'client_secret' => 'abc123...',
            ],
        ],
    ],
);
```